**A shell with only `GOOGLE_CLOUD_PROJECT` set**

A developer's shell already exports `GOOGLE_CLOUD_PROJECT`, and the developer expects the `ant` CLI to reach Claude Models on Google Cloud (Anthropic managed). That variable by itself leaves `ant` unchanged. The CLI (1.43.0 or later) moves to this platform when the Anthropic-specific project, workspace ID or location is set by variable or flag, as with `ANTHROPIC_GOOGLE_CLOUD_PROJECT` or `--google-cloud-workspace-id`. The setup is confirmed when `Google Cloud` is listed as the active credential by `ant auth status`.